Does downstream parsing code have to be rewritten when a Claude Platform integration moves from scheduled time-range queries to a saved cursor? The returned data gives no reason to, because only the client's persisted state between calls is different. Window polling and cursor-driven incremental reads of the Compliance API Activity Feed both return identical `Activity` objects, so a record has the same shape whichever pattern fetched it.